`EnforcedSpendLimitReachedError` is the class for the spend-cap error code in the Claude Python SDK (`anthropic.EnforcedSpendLimitReachedError`) and TypeScript SDK (`Anthropic.EnforcedSpendLimitReachedError`). The C# counterpart is `Anthropic.Models.AnthropicEnforcedSpendLimitReachedException`. Every error code, meaning a label for one specific cause, gets a class of its own. Since a class also catches its subclasses, `RateLimitError` catches the spend-cap error too, as does `AnthropicRateLimitException` in C#. Put the narrower class first.